Dos and don'ts are the explicit conduct instructions in a customer support prompt for the Claude API. They state how Claude should interact with the customer, and Anthropic advises including any important ones in addition to the static product information and the sample conversations. Their content might draw from a company's brand guardrails or from its support policies. "Do not mention any competitor's products or services" is one such instruction, taken from the Acme Insurance chatbot that Anthropic provides as a Python example.